**Test users: the gate on a pre-launch app**

**Test users** is the list that controls who may link an OAuth app for Linked billing, the Claude API beta that charges requests to a customer's Claude organization, before that app is live. People are added by their Claude email address. Anyone whose address isn't on the list can't link the app during that period, so whoever will approve a trial link has to be added first.